**Q: I record course lessons straight to camera, with plenty of flubbed takes and "ums." What would the Descript plugin for Claude do with one?**

A course lesson like that falls under edit-talking-head-video, one of the items included in the Descript plugin. Its Claude marketplace listing says it turns a raw talking-head recording, such as a vlog, tutorial, or course lesson, into a finished video. On the cutting side, it removes retakes and filler words and tightens the pacing. On the visual side, it adds layouts, lower-thirds (text graphics in the lower part of the frame), and b-roll (supplementary footage). Your flubbed takes and "ums" are the retakes and filler words it is described as removing.